An IT helpdesk bot runs on Amazon Bedrock. Its developer maintains a hand-written loop that resends declined questions to another model and would like to delete it. He is also weighing a move from Claude Sonnet 5.5 to Claude Sonnet 5.6.

Client-side fallback can replace the loop. It is SDK middleware, set once on the client, that retries a refused Messages API request on the next model in a list. On Amazon Bedrock it is in beta for Claude Fable 5.1, Mythos 5.1, Fable 5, Mythos 5, Opus 5.5, Opus 5, Sonnet 5.5, and Haiku 5.5.

The bot's current model, Claude Sonnet 5.5, is covered. Claude Sonnet 5.6 is missing from the Amazon Bedrock list, as are Claude Fable 5.2, Mythos 5.2, and Opus 5.6. Amazon Bedrock (bedrock-runtime) is listed separately with different models, so he should confirm which of the two the bot uses.